**Q: Should I run a cron job that copies my agent's memory files somewhere, just to keep a record of changes?**

The platform already keeps that record. In Claude Managed Agents memory stores (public beta), every mutation to a memory, which is one text file in the store, produces a memory version with a `memver_...` ID. A version is an immutable snapshot, and its `operation` says what happened:

- `created`
- `modified`
- `deleted`

Because a snapshot is taken for each change and not on a schedule, intermediate states are captured too. The versions give you an audit trail, point-in-time rollback and redaction. They also mean that a secret written by mistake needs its versions redacted in addition to deleting the memory.